Editors at a hiking-trail guide ask an agent to gather route details, and they have two complaints about the home-built version. Nothing appears until the job ends, and a forgotten instruction such as "loops only" means starting over.

Both are handled by Claude Managed Agents (beta). The app sends the editor's request as an event, a message to a session, which is a running agent instance. Claude then runs tools autonomously and streams results back through server-sent events (SSE), so the app can display them as they arrive.

While the agent is working, the app has two controls. It can send additional user events to guide the run, which covers the late "loops only" note. It can also interrupt the agent to change direction, which suits an editor who realizes the wrong region was requested.